**Questions and Answers: Reaching Claude Quickly on the Desktop, Including Linux**

*What does the Claude desktop app offer for fast access?*
The app is always accessible from the dock. It also includes quick entry, a feature that gives instant access to Claude from anywhere in the system. Beyond access, the app provides desktop extensions, which connect Claude with local tools and files.

*Does the Quick Entry hotkey work in Claude Desktop for Linux?*
The answer depends on whether the desktop runs on X11 or native Wayland. On X11 the Quick Entry global hotkey works. Native Wayland adds a requirement, which is the desktop's GlobalShortcuts portal.

*What should a Wayland user check if the hotkey does not respond?*
The GlobalShortcuts portal is the stated requirement for the hotkey on native Wayland, so the user should check whether the desktop provides it.

*Can a Linux user dictate to Claude?*
Not in this release. Dictation is unavailable in the Claude Desktop for Linux beta.

*Is Computer Use part of the Linux beta?*
Computer Use is not yet available on Linux. Anthropic says that it is coming soon.

*Which products does the Linux beta have at launch?*
Chat, Claude Cowork, and Claude Code are all available at launch in Claude Desktop for Linux.